Giving a Claude API request an advisor model from Go takes one tool entry and one beta flag. The entry says which model advises, through the `Model` field of `anthropic.BetaAdvisorTool20260301Param`, and a pointer to that struct goes in the `OfAdvisorTool20260301` variant of `anthropic.BetaToolUnionParam`. The flag, placed in `Betas` because the advisor tool is in beta, is `anthropic.AnthropicBetaAdvisorTool2026_03_01`. An advisor that is not >= the top-level executor model produces a 400.

```go
advisor := anthropic.BetaToolUnionParam{
    OfAdvisorTool20260301: &anthropic.BetaAdvisorTool20260301Param{
        Model: "claude-opus-5-6",
    },
}
betas := []anthropic.AnthropicBeta{anthropic.AnthropicBetaAdvisorTool2026_03_01}
```